Inference hooks let a Claude Enterprise organization's AI security server deny a prompt before it reaches the model. After a denial in claude.ai, including Claude Desktop and the mobile apps, the user continues by editing the denied message or an earlier one. Starting a new chat also works. A corrected copy sent as a new message is the wrong route, because the denied message stays in the conversation that is resent. On the web and in Claude Desktop, an edit resends the message's attachments unless the user removes them.